**Troubleshooting numbers in a hillclimb `report.html`**

These entries cover the report rendered from hillclimb state schema v2, in which `variants` are the versions being compared (baseline first) and `examples` are the rows of the eval set.

**Symptom: the value set in `variants[].metrics` does not appear.**
That field is a fallback only. It is used for a metric that is absent from every example's `scores`, such as a `train_score` taken from `summary.json`. As soon as the metric shows up per row, the renderer ignores the per-variant value. To change the displayed number, correct the per-row scores.

**Symptom: the percentage changes after a split or tag filter is applied.**
This is intended. The UI calculates every aggregate from `examples[].results` at render time, so the `% (n/N)` figure describes the rows currently listed, whether filtered or not.

**Symptom: a pass/fail cell reads `67% (2/3)`.**
The case was run more than once. A rep is one repeated run of a case, and with `reps > 1` a binary metric displays the share of reps that passed. Here two of three did. A float metric displays `mean ± sd` instead.

**Symptom: a score is grey and labelled "within noise".**
The score is a `SplitScore` whose optional `significant` boolean is false. That flag is a comparison against the baseline. Only `score` is required on a `SplitScore`; `ci_lo`, `ci_hi` and `n` are optional as well.

**Symptom: a variant marked suspicious is still in the charts.**
Setting `suspicious.note` adds a WARNING badge to the variant, and hovering over the badge reveals the note. The variant keeps its place in tables and charts, because the flag informs the reader without removing data.